**Q: I'm a product manager. Claude Code is only for engineers, right? I just want to understand how our export feature works.**

It isn't limited to engineers. You can ask the codebase a product question and state your role in the prompt, as in this example from the Claude Code prompt library:

```
I am a PM. walk me through what happens when a user clicks Export to PDF, from the UI down to the result
```

For unfamiliar code in a specific file, you can also ask Claude Code for a written explanation with a diagram, delivered as an HTML page and opened in your browser:

```
explain what src/scheduler/queue.ts does and how data flows through it. write it up as an HTML page with a diagram, then open it in my browser
```

Change the button name and file path to match your product.